**I assumed the featured items on Claude's public Explore page are just whatever gets the most clicks. True?**

That's not how Anthropic describes it. When it announced Explore on December 9, 2026, Anthropic said it wanted the public page to feel like a small exhibition, so it chose each featured artifact itself. An artifact is something a person makes by describing it to Claude, such as a dashboard or a pricing calculator. Anthropic said it was starting with work from two groups: people at Anthropic and a few creators whom it invited.